**Search coverage in the merged Claude experience**

Search in the new Claude experience, which merges Claude Cowork and chat, covers your chats and new conversations. As a current limitation, it doesn't include older Cowork tasks. You can still find those by name in Recents, the list holding chats and tasks together, or in Library if you have the new look. The new experience rolls out in stages on Pro, Max, and Ultra plans, and is available on Team and Enterprise plans where Chat and Cowork unified is turned on.